**What does a permission policy actually guard?**

*I'm adding a custom tool to a self-hosted Claude Managed Agents setup and thought of the permission policy as a lock around the tool. How far does it go?*

It is narrower than a lock. A permission policy in Managed Agents (beta) determines one thing: whether the model's call to a tool runs. Code executing on the worker's host can skip that path and reach the custom tool's code or credentials directly, and the policy doesn't stop it. The agent's own `bash` commands are part of that code. So if your custom tool needs the `always_ask` or `auto` policy, serve it from a process that the sandbox can't reach. Anthropic can't enforce the policy against code on your host for you.